Features and integrations permissions on Claude Team and Enterprise plans cover four actions: enabling native integrations, enabling custom integrations, enabling capabilities and enabling public projects. Among the built-in roles, all four actions are limited to Owners and the Primary Owner. Neither the User role nor the Admin role can enable any of them.